Wherever the Messages API supports mid-conversation system messages (system-role entries added inside `messages`), it also offers the turn-scoped kind, which reaches the model for one turn and then costs no tokens. The model and platform lists are identical, and they include the Claude API, Amazon Bedrock and Microsoft Foundry. The turn-scoped kind is a beta feature, though, so a request that uses it has to send a beta header: `mid-conversation-system-clear-at-2026-08-21`.